Getting a session ID and status in Claude Managed Agents means starting a session, which in Python combines a versioned reference to a previously created agent, the ID of a previously created environment, and `async_tools={"type": "enabled"}`. The two values are then read as `session.id` and `session.status`. All of this goes through one method in the SDK's beta namespace, `client.beta.sessions.create`:

```python
agent_ref = {"type": "agent", "id": agent.id, "version": agent.version}

session = client.beta.sessions.create(
    agent=agent_ref,
    environment_id=environment.id,
    async_tools={"type": "enabled"},
)
print(session.id)
print(session.status)
```